# Design note: who administers Claude plugins, and where

An organization on a Claude Team or Enterprise plan that plans its plugin administration has two questions to settle: which control covers each product surface, and which people can operate it.

## Surfaces

For members in claude.ai and Cowork, the control is **Organization settings > Plugins & skills** (https://claude.ai/admin-settings/skills), where Owners decide which plugins members can use. For developers in the Claude Code command line, plugin policy belongs to Claude Code managed settings. If one plugin has to reach both groups, the plan should state whether it relies on **Plugins & skills**, on managed settings, or on both together.

## People

On both Team and Enterprise, Owners and Primary Owners manage the organization's plugins. The plan shouldn't assign this work to someone on the strength of the role labeled **Admin** in the members list, because that role doesn't include the plugin settings.

Enterprise adds a way to delegate. A member whose custom role includes viewing or managing the organization's libraries can open the plugin settings too. The permission is the **Libraries** row in the roles editor, found at **Organization settings > Roles**.

The two levels suit different jobs:

* **Managing libraries** fits a member who is expected to manage the organization's plugins.
* **Only viewing libraries** fits a member who reviews them. This person sees the settings, but without the availability settings and without the **Add** menu or **Add plugins** button.

A Team organization leaves plugin management with its Owners and Primary Owners, since the custom-role route applies to Enterprise.